**Q: We're still on `server-side-fallback-2026-06-01`. What actually changes if we move to the July header?**

Both server-side fallback betas on the Claude API accept a `fallbacks` list. The differences:

- `"default"` routing: `server-side-fallback-2026-06-01` returns a 400 error, while `server-side-fallback-2026-07-01` accepts it.
- Unsupported `thinking`, effort or task budget: June returns a 400 error, so you set the whole field on the entry. July falls to the model's default.
- An entry's `output_config`: June replaces the whole object, and July combines it with the request's field by field.
- `null` on an entry: June counts it as not set. July unsets the value, except for `max_tokens`, where it counts as not set.

Those two are your only choices. With any other `server-side-fallback` beta, `fallbacks` returns a 400 error.